**`claude-haiku-5-5` and `claude-sonnet-5-5` in Summary Indexed Documents**

`claude-haiku-5-5` and `claude-sonnet-5-5` divide the work in the Claude Cookbook's Python example of Summary Indexed Documents, a RAG method that ranks documents through their summaries. Haiku 5.5, identified as `claude-haiku-5-5`, handles the ranking in `rank_documents`, chosen there as the cheaper, faster model. The remaining two jobs go to `claude-sonnet-5-5`: writing the summary of each document and extracting the relevant clauses from the document that ranks first.